**Does "served" mean "published to members"?**

*Before I upload an unfinished plugin with the Claude Enterprise Plugins API, I'd like to know whether it goes live to the whole company straight away.*

Not because of serving alone. The API keeps two questions apart. The served version decides which build members get, and installation settings decide who can use the plugin. Your first build becomes the served version, yet that does not make the plugin available to members.

A plugin created through the API inherits the default installation setting of its marketplace. That default is `not_available` unless someone has set one, so check the marketplace before uploading if exposure worries you. To control access for the plugin itself, use `POST /v1/organizations/plugins/{plugin_id}/installation_settings/{target}` for the organization or one group.